# Troubleshooting: skills didn't arrive after moving Claude Desktop to Claude Enterprise

**Symptom.** A user moved from Claude Desktop on a cloud provider to Claude Enterprise, and their skills are missing. Plugins and plugin marketplaces may or may not have come across, which helps narrow the cause.

**Cause 1: a policy setting is off.** Open **Organization settings > Plugins & skills > Policy**. Skills migrate only when both **User-created skills** and **Skill and plugin security scanning** are on. Plugins and plugin marketplaces depend on **User-created skills** alone, so plugins present with skills absent points toward the scanning setting.

**Cause 2: the user has a custom role.** Custom roles also need the skills permissions, which you grant in **Organization settings > Roles**.

**Cause 3: scanning is locked off for a reason other than HIPAA.** Zero data retention and customer-managed encryption keys are examples of such reasons. In that case skills stay behind while plugins and plugin marketplaces still migrate. Users won't find the skills offered under **Settings > Privacy > Import**. The fix is for each user to upload them in **Customize > Skills**.

**Cause 4: the organization is HIPAA-ready.** Here the gap is wider and expected. No skills migrate, and neither do local MCP servers, extensions, plugins, or plugin marketplaces. **Settings > Privacy > Import** also shows these users no instructions or **Notes from Cowork** to add. An organization that needs HIPAA should be made HIPAA-ready before users first sign in to Claude Enterprise.

**Prevention.** Turn on both policy settings and assign the role permissions as part of preparation, ahead of the configuration change that starts the move.